Onfire is an AI revenue-intelligence platform built for technical-buyer go-to-market (GTM) work, meaning sales efforts aimed at technical buyers. On the Claude marketplace it appears as a connector with the tagline "GTM intelligence, prospecting, and buying signals." The listing offers an "Add to Claude" option, and adding it brings Onfire's revenue-intelligence capabilities into Claude.